**Reference: the nine tools of the Mastercard Developers plugin for Claude**

The Mastercard Developers plugin, which appears in the Claude marketplace and links an AI assistant to Mastercard's developer platform, exposes nine tools. A tool is a named operation that the assistant can call through the plugin. The groupings in the table follow the wording of the tool names.

| Group | Tools |
|---|---|
| Services | `get-services-list` |
| Documentation | `get-documentation`, `get-documentation-section-content`, `get-documentation-page` |
| API operations | `get-api-operation-list`, `get-api-operation-details` |
| Integration guides | `get-oauth10a-integration-guide`, `get-oauth20-integration-guide`, `get-openfinance-integration-guide` |

Every one of the nine names begins with `get-`. One tool concerns services, three concern documentation, two concern API operations and three concern integration guides.

The last group matches the three authentication guides that the plugin provides. The OAuth 1.0a guide is retrieved with `get-oauth10a-integration-guide`, the OAuth 2.0 guide with `get-oauth20-integration-guide`, and the Open Finance guide with `get-openfinance-integration-guide`. In these identifiers the version numbers are written without dots ("10a" and "20"), and "openfinance" is a single word.

Taken together, the tools are how an agent reaches what the plugin's marketplace listing promises: live access to Mastercard's full API catalog, with endpoint specs, details of requests and responses, and structured documentation that includes code samples.